Kofi calls a tool on his Python MCP server from the MCP Inspector and thinks he has found a bug: the one available room shows up twice.

```json
{
  "content": [
    {
      "type": "text",
      "text": "{\"available_rooms\":[{\"id\":3,\"name\":\"Room 215\",\"seats\":12}]}"
    }
  ],
  "structuredContent": {
    "available_rooms": [
      {
        "id": 3,
        "name": "Room 215",
        "seats": 12
      }
    ]
  },
  "isError": false
}
```

Nothing is wrong. The line `"isError": false` means the call worked. The repetition comes from the MCP Python SDK, which sends this list in two fields. The `structuredContent` field holds it as JSON, and the `content` field holds the same JSON as text, for apps that read only `content`. The server found a single room, Room 215, which seats 12, so Kofi has no duplicate to remove from his code.